**`CLAUDE_CODE_SHELL_PREFIX` and Bash tool calls**

`CLAUDE_CODE_SHELL_PREFIX` names a wrapper for the shell commands Claude Code spawns, and the wrapper receives each command line in `$1`. For Bash tool calls, `$1` holds more than the command Claude ran. It contains the full shell invocation that Claude Code assembles, including environment setup. The wrapper still runs it by re-evaluating the argument with a shell:

```bash
exec bash -c "$1"
```